# Worked Example: An Alternatives Brief for the Vasquez Household

Suppose Claude, running Anthropic's Claude for Financial Advisors plugin, must ask CAISey (CAIS's assistant) for an alternatives brief on the Vasquez household, with a window that starts on January 1, 2025. The plugin's file providers/cais/ask-caisey.md gives the template, and Claude fills `{household}` with the subject and `{since}` with the start of the window:

```
For the Vasquez household, please list every alternative investment position. For each one, give the account it is held in, the fund name and share class, the manager and strategy, and whether it is a drawdown fund or an evergreen or interval fund; the commitment, called to date, unfunded commitment and NAV, each with its as-of date; the capital calls, contributions, distributions, subscriptions and redemptions since January 1, 2025, with their dates and amounts; any upcoming capital calls, with amount and due date; the lockup and redemption terms; and IRR, TVPI, DPI and RVPI, saying whether each is net or gross. Please name the household you are answering about, and if more than one household matches, list them instead of answering.
```

The household's name is the only client detail present. The rules keep out anything from the meeting, the CRM or the advisor's notes, along with circumstances, ages and reasons.

Now suppose the answer omits manager and strategy. Those fields, in plain words, become `{missing}` in the follow-up:

```
For the same positions, please give the manager and strategy. Please name the household you are answering about.
```

The fourth placeholder, `{fund}`, is unused here. It holds a fund's name as given, plus the share class where one was given.

Had the subject been an account, Claude would write "the Vasquez Family Revocable Trust account", because without that last word CAISey searches its households and finds none. The opening question would then end with the account version of the closing request, which asks CAISey to name both the household and the account.